**Checking who belongs to a Claude team**

To find out whether a new hire is already on the team, or to see everyone who is, look at the complete member list. On a Claude Team or Enterprise plan, this list is available to people holding either the Admin role or the Owner role. They reach it by opening Organization settings and going to Organization.